Every Monday, the founder of a recipe-localization tool pastes server logs into a spreadsheet to see which publishers used Claude most. The publishers are linked customers under Claude Platform OAuth, which is in beta.

The Claude Console already shows this. Each linked publisher has a user profile in the founder's organization, and the User profiles page at platform.claude.com/customers/user-profiles lists them. Every profile has three figures covering the last 28 days: **Requests**, **Tokens** and **Your spend**. Clicking a profile opens its usage, viewable over the last 7, 28 or 90 days, so the 7-day view suits the weekly review and the 90-day view shows a longer trend.

When the question is only who is linked to a particular OAuth app, that app's **Overview** tab lists its linked customers too.